For building a Google Data Studio dashboard or auditing one that already exists, the Claude marketplace lists a plugin whose skills address GA4, Search Console, Google Sheets and BigQuery. Those skills also extend to calculated fields, blends, filters, and secure report sharing. Data Studio is the tool formerly named Looker Studio. The plugin is called Data Studio Skills - Automations.app.